**Listing a Managed Agents session's threads with AWS credentials**

An AWS access key ID, secret access key, session token, region and workspace ID let a shell user read a session's threads through Claude Platform on AWS. The region appears in both the hostname and the signing string.

```bash
curl https://aws-external-anthropic.$AWS_REGION.api.aws/v1/sessions/$SESSION_ID/threads \
    --aws-sigv4 "aws:amz:$AWS_REGION:aws-external-anthropic" \
    --user "$AWS_ACCESS_KEY_ID:$AWS_SECRET_ACCESS_KEY" \
    -H "x-amz-security-token: $AWS_SESSION_TOKEN" \
    -H "anthropic-workspace-id: $ANTHROPIC_AWS_WORKSPACE_ID" \
    -H 'anthropic-version: 2026-10-21' \
    -H 'anthropic-beta: managed-agents-2026-04-01'
```

The token goes in `x-amz-security-token` and the workspace in `anthropic-workspace-id`. The operation being called is List Session Threads, part of the Managed Agents beta.